**Calling Set Spend Limit with curl**

Set Spend Limit, the Claude API's beta `POST /v1/organizations/spend_limits` method, can be called from the shell with curl. The command below gives one Claude Enterprise member, identified by a tagged `user_id`, a monthly cap of $500.00. The `amount` of `"50000"` is in cents for an organization billed in USD.

```bash
curl https://api.anthropic.com/v1/organizations/spend_limits \
    -H 'Content-Type: application/json' \
    -H 'anthropic-version: 2026-10-21' \
    -H "Authorization: Bearer $ANTHROPIC_API_KEY" \
    -d '{
          "amount": "50000",
          "scope": {
            "type": "user",
            "user_id": "user_01WxYzAbCdEfGhJkMnPqRsTu"
          },
          "period": "monthly"
        }'
```